Whole quest scripts for a role-playing game come from one simple Python call that waits for the finished text. The studio's developer wants to raise the output ceiling as high as that kind of call allows without rewriting it to handle text in pieces.

The Anthropic Python SDK requires streaming when `max_tokens` is above about 21k. A non-streaming request to the Claude Messages API that aims for a very long output therefore uses a value just under that line, such as 20000:

```python
client = anthropic.Anthropic()
response = client.messages.create(
    model="claude-opus-5-6",
    max_tokens=20000,
    messages=[{"role": "user", "content": "Write the full script for the harbor quest"}],
)
```

Anything higher than roughly 21k means switching to streaming. A script can still be cut off, so the code checks `response.stop_reason`: `max_tokens` shows that the 20000 limit was reached, and `model_context_window_exceeded` shows that the model's context window filled first.